**The grader scores a generated summary. Show it or link it?**

*My app on the Claude API writes several files per eval case, but the grade depends only on the summary. What goes inline on the results page I build alongside `report.html` for my hillclimb?*

Inline the summary and link the other files. In a hillclimb, where changes are proposed and scored round by round, an extra results page displays just one kind of artifact directly: the one the grade depends on. The split overrides that allowance. When a case belongs to the test split, the cases held out from the session proposing changes, its summary must not be embedded either. Put a link to the file in that spot.